**I thought an MCP App's UI could only display what the host hands it. Can a button in the UI really trigger a tool on my server?**

It can. The `App` class from `@modelcontextprotocol/ext-apps` has a `callServerTool()` method that lets your UI proactively call tools on the MCP server. You pass the tool's `name` and its `arguments`. This TypeScript handler refreshes a displayed time when a button is clicked, where `app` is your connected `App` instance and the other two variables are page elements:

```typescript
getTimeBtn.addEventListener("click", async () => {
  const result = await app.callServerTool({
    name: "get-time",
    arguments: {},
  });
  const time = result.content?.find((c) => c.type === "text")?.text;
  serverTimeEl.textContent = time ?? "[ERROR]";
});
```

Every call is a round-trip to the server, so design the UI to handle that latency gracefully.